**When an idle Managed Agents session is still waiting on you**

An idle status doesn't always mean a Claude Managed Agents streaming loop should exit, because the session may be waiting for the client to respond. A Python loop that handles custom tools over `client.beta.sessions.events.stream` checks the stop reason on each `session.status_idle` event. It continues when the type is `requires_action` and leaves otherwise.

```python
for event in stream:
    if event.type == "session.status_idle" and event.stop_reason.type != "requires_action":
        break
```